The Compliance Access Key that an organization already holds is the credential under which Access Transparency events appear. These events, which record human views of covered content by Anthropic personnel, arrive as `anthropic_access` activities on the existing Compliance API Activity Feed, so no new endpoint or credentials are required. Audit, export and SIEM integrations built for the Compliance API still apply. If the Compliance API is off, the organization has to turn it on and create a key first.